中央社新聞 CNA TAIWAN NEWS is a connector in the Claude marketplace, listed at claude.com/marketplace/plugins/cna-mcp. It gives Claude direct access to the proprietary database of CNA (中央社), the Taiwanese news organization, so that Claude's answers can be traced back to the original news articles. The listing's English tagline reads "Taiwan CNA news, sourced answers." The connector requires an active account, which the Chinese description spells out as registering for a subscription plan before use.